S&P Global's earnings-preview-single skill, which generates an HTML earnings preview for one company, requires the disclaimer "Analysis is AI-generated — please confirm all outputs" in exactly three locations and treats the report as incomplete without it. The first is a centered yellow banner immediately before the cover header, and the same markup opens the appendix, ahead of its table:

```html
<div class="ai-disclaimer">Analysis is AI-generated — please confirm all outputs</div>
```

The remaining copy is a prominent yellow banner inside the page-footer div:

```html
<div class="footer-disclaimer">Analysis is AI-generated — please confirm all outputs</div>
```